Devon leads a small team making an online tutoring app and has a feature list: camera on, mute a noisy student, text chat, screen sharing, showing each participant's video, and grabbing frames for a custom effect. He wants to know which object handles each item.

The Zoom plugin's Windows guide to the Zoom Video SDK (anthropics/knowledge-work-plugins) maps tasks to navigation paths. Four of Devon's tasks start from the root `IZoomVideoSDK` object: starting your camera goes to `IZoomVideoSDKVideoHelper`, muting a user goes to `IZoomVideoSDKAudioHelper`, sending a chat message goes to `IZoomVideoSDKChatHelper`, and starting a screen share goes to `IZoomVideoSDKShareHelper`.

The other two start from a user object, `IZoomVideoSDKUser`. Subscribing to someone's video leads to `IZoomVideoSDKCanvas`, and getting raw YUV frames leads to `IZoomVideoSDKRawDataPipe`. So Devon needs a user object in hand before he can display or process anyone's video.